**I'm new to Anthropic's employment-legal plugin and a little nervous. If I open an investigation that ends up with the same identifier as one I already have, will the old one just get replaced with no notice?**

The instructions say it shouldn't happen silently. The `investigation-open` skill in the `employment-legal` plugin, from the claude-for-legal repository, refers to a matter's short identifier as its slug, and its third instruction to Claude reads: "If a matter with the same slug already exists, warn before overwriting." So when you run `/employment-legal:investigation-open` and the new matter's slug matches an existing one, Claude is told to warn you first.